Required environment variables for an entry in the GitHub repository anthropics/claude-code-playground belong in a `.env.example`; a real `.env` is never used to document them. The test that goes with this rule is whether the entry runs from a clean checkout when its README is followed with nothing but placeholder configuration. Contributors confirm both points as one item of the pre-flight checklist, `_template/PREFLIGHT.md`.